A long, angry message lands in Tomasz's queue. It mixes an error description, a remark about colleagues who are stuck and a complaint about earlier replies. He needs the facts pulled apart before he can decide anything.

The first step of the ticket-triage skill, part of Anthropic's customer-support plugin in anthropics/knowledge-work-plugins, is parsing. It tells Claude to read the input and extract five things:

- **Core problem:** what the customer is actually experiencing.
- **Symptoms:** the specific behavior or error they see.
- **Customer context:** who they are, with any account details, plan level or history available.
- **Urgency signals:** whether they are blocked, whether this is production, and how many users are affected.
- **Emotional state:** frustrated, confused, matter-of-fact or escalating.

In Tomasz's message, the error belongs under symptoms, the stuck colleagues under urgency signals, and the tone under emotional state. Categorizing and prioritizing follow in the next step.